A podcast network has Claude write show notes from episode transcripts, and a second Claude call scores each set of notes against written criteria, called a rubric. One criterion, "mentions every topic discussed," looked harmless in review. The developer worries that it may favor long lists over notes a listener would actually read, but staring at the rubric cannot settle that.

The build-eval workflow for Claude-powered apps (`/claude-api build-eval`) handles this with a pilot. A rubric can seem sensible in the abstract and still reward the wrong thing, and the only way to catch it is to watch what the grader really does. The developer runs the grader on a handful of episodes, five for example, and reads every grade beside the show notes that earned it. If a bloated list outscores a crisp summary, the pilot exposes the criterion that needs rewriting.